`saveFormState()` and `restoreFormState()` are the progress-preservation functions in the Form Completion Assistant use case of the partner-built Zoom plugin (anthropics/knowledge-work-plugins). The first runs before co-browsing assistance and stores the form's values in `localStorage` under the key `"form_draft"`. The second runs on page reload, parses the draft and writes each saved value back into the field with the matching `name`.

```javascript
function saveFormState() {
  const formData = new FormData(document.getElementById("loan-application"));
  localStorage.setItem("form_draft", JSON.stringify(Object.fromEntries(formData)));
}

function restoreFormState() {
  const saved = localStorage.getItem("form_draft");
  if (saved) {
    const data = JSON.parse(saved);
    Object.entries(data).forEach(([name, value]) => {
      const field = document.querySelector(`[name="${name}"]`);
      if (field) field.value = value;
    });
  }
}
```